`/brand-voice:enforce-voice`, part of Tribe AI's Brand Voice plugin for Claude Cowork, searches for brand guidelines in a fixed sequence and stops as soon as it finds them. The first place is session context, meaning guidelines that were generated earlier in the same conversation. The second is a local file, `.claude/brand-voice-guidelines.md`, inside the user's working folder. When no working folder is set, the command has Claude skip the file check.